Under the desktop extension allowlist, which Owners and Primary Owners of Team and Enterprise plans use to manage extensions in Claude Desktop, an extension that a user installed from a file stays turned off. This holds even if an Owner uploads the same file as a custom extension for the organization. The user needs to install the allowlisted copy from the in-app registry instead.